**Someone left the company and we disabled their account in our identity provider. When do they lose Claude Code access through the Claude apps gateway?**

Their session expires within `ttl_hours`, on the condition that your identity provider (IdP) refuses the disabled user's next refresh. Disabling the account therefore doesn't necessarily cut access at that moment: the cutoff is bounded by the `ttl_hours` value, and it depends on the IdP rejecting the refresh. This applies to Claude Code sessions signed in through `/login`. To force sessions out on the server side instead of waiting, use JWT secret rotation on the gateway.